**Q: Code map playground: which fill for Express routes and middleware?**

Use #fef3c7, which the template labels amber-100. The code-map template in Anthropic's Playground plugin (repository anthropics/claude-plugins-official) describes interactive diagrams of codebase architecture, where each component is drawn as a node, a rounded rectangle with a title and a file path. Its light-theme palette assigns one node fill per layer, and Express routes, middleware and handlers all belong to the Server/API layer. A component such as an auth middleware at `src/middleware/auth.ts` fits that description and would be filled with #fef3c7. The value comes from the palette for the light theme.